**How much goes to helpers and how much to the conversation?**

Kwame builds internal automation at a media company. His Claude Code sessions spawn subagents and run a mod that calls a model on its own, and he sees only one combined cost figure. He wants to know which part of the system is spending.

The `query_source` attribute on Claude Code's OpenTelemetry cost counter, `claude_code.cost.usage`, gives the category of subsystem that issued each request. It takes one of five values: `"main"`, `"subagent"`, `"auxiliary"`, `"plugin_model_complete"`, or `"plugin_model_classify"`.

The final two mark requests that a mod makes with `$.model.complete` or `$.model.classify`. Claude Code counts those requests from v2.1.324, so totals can step up after an upgrade. Grouping by `query_source` lets Kwame see the mod's share next to main and subagent spending.